**What does "Claude Code isn't available on your account" mean?**

*My company pays for Claude, so I thought everyone automatically had Claude Code. I opened claude.ai/code and got this message instead.*

Access depends on your seat. The message means that the seat you hold in the currently selected organization doesn't include Claude Code.

There are two ways forward. If you're a member of another organization, click **Switch organization** on that same page. Otherwise, ask an Owner of the organization to assign you a seat that includes Claude Code. Enterprise users in particular can use Claude Code cloud sessions only with such a seat.